**The 100,000-character limit on inline tool results**

The 100,000-character threshold decides when Claude Managed Agents writes a tool's output to a file in the sandbox. Output longer than that is offloaded automatically, with nothing to configure. The limit is measured in characters, not tokens; 25,000 tokens is only its rough equivalent. It covers tools from connected MCP (Model Context Protocol) servers and the built-in tools of `agent_toolset_20260401`, such as `grep` and `bash`.